**Zoom user types: Basic, Licensed, On-prem and None**

Basic, Licensed, On-prem and None are the four Zoom user types listed in the Zoom plugin's "User and Meeting Creation Chain" guide, in the anthropics/knowledge-work-plugins repository. Each has a numeric value and a hosting ability.

| Type | Value | Description | Can Host? |
|---|---|---|---|
| Basic | 1 | Free user | Limited |
| Licensed | 2 | Paid license | Yes |
| On-prem | 3 | On-premise deployment | Yes |
| None | 99 | No license | No |